A union representative is helping a warehouse worker who cannot work after an injury and is waiting on weekly payments. She asks why an insurance technology company would care about getting a benefits calculation running in hours. Bill Pieroni of DXC Technology gave his reason in Anthropic's customer story about the company. DXC stood up a Claude-powered workers' compensation app in eight hours for pre-injury average weekly earnings, the number that determines what an injured worker receives while recovering. Pieroni tied the speed to the people who are waiting. "These are injured people," he said. "This is making a real difference. These people need this money. They can't wait for it. It's not about compliance. It's about doing the right thing for the insured."